A market-research startup runs an agent that searches, calls tools in a loop and writes briefs. It is upgrading from Claude Fable 5 to Claude Fable 5.1, and the engineer plans to change only the model and leave the prompt and the loop alone.

Before doing so she should read "Prompting Claude Fable 5.1" on Claude Platform, which also applies to Claude Mythos 5.1. The guide covers differences from Claude Fable 5 in eight areas:

- effort levels
- finishing long tasks
- user-facing progress updates
- passing thinking blocks back unchanged
- tool-call batching in agent loops
- search triggering at low effort
- formatting
- writing density

Several match her product. Thinking blocks and tool-call batching concern the loop, search triggering concerns the research step, and formatting and writing density concern the briefs. The model guide comes first, followed by the general prompting techniques for current Claude models.